A country code, a phone number and a display name describe a phone user to invite in the Zoom Video SDK for Windows. Each is a `const zchar_t*`, stored in `countryCode`, `phoneNumber` and `displayName` on the struct `InvitePhoneUserInfo`. View dimensions are integers instead, kept as `width` and `height` in `ZoomVideoSDKViewSize`. These layouts are documented by the Zoom plugin in anthropics/knowledge-work-plugins, in its Windows API reference. The example assumes `code`, `number` and `name` are `const zchar_t*` variables.

```cpp
InvitePhoneUserInfo info;
info.countryCode = code;
info.phoneNumber = number;
info.displayName = name;
```